Content-level cache-breakers in Claude API prompt caching come from what the request contains, as opposed to its parameters. There are three to audit. Dynamic content above a breakpoint (the marker for the end of a cached prefix) changes that prefix between requests. Every context-editing pass breaks the cache, not only the first. And a thinking block that the API drops changes the messages cache from that block onward.